**Q: I'm fairly new to this. I'd like my own application to drive Pulumi from code, maybe as a portal where developers can request infrastructure for themselves. Which skill in the Pulumi plugin for Claude fits?**

The matching skill is `pulumi-automation-api`. The Pulumi plugin's listing in the Claude plugin marketplace says to load it when a user asks how to run Pulumi programmatically, meaning from code. The listing also names embedding Pulumi in an application, orchestrating multiple stacks in code, and building a self-service infrastructure portal. Your plan touches several of these: having an application drive Pulumi is the embedding case, and a portal where developers request their own infrastructure is the self-service case.